Designing a database table for a newsroom's Claude integration, Ingrid needs columns for each ordinary model step in a response. She must know which counts to store and which values may be null.

The Claude beta Messages API describes such a step as a `BetaMessageIterationUsage` entry in `usage.iterations`, with `type: "message"`. It reports `input_tokens` and `output_tokens`, the tokens used; `cache_creation_input_tokens`, the input tokens used to create the cache entry; and `cache_read_input_tokens`, the input tokens read from the cache. The two cache counts default to 0, and all four counts have a minimum of 0. `cache_creation`, a breakdown of cached tokens by TTL, and `model`, a Model, can each be null, so Ingrid makes those columns nullable.

```json
{
  "type": "message",
  "cache_creation": null,
  "cache_creation_input_tokens": 0,
  "cache_read_input_tokens": 0,
  "input_tokens": 1200,
  "model": null,
  "output_tokens": 300
}
```